# How to confirm that an LLM gateway routes models for Claude Code

The first step in rolling out an LLM gateway for Claude Code is a minimal request from your shell, which shows whether the gateway reaches your provider's API.

**Choose a key.** `<gateway-key>` below can be any administrative, test, or developer key the gateway accepts. An administrative credential is one you hold if your gateway product issues it for its admin or test interface. Without one, issue yourself a developer key first. The provider credential does not belong in this command, because it is configured on the gateway and never appears in client commands.

**Send the request.** In Bash or Zsh, substitute your gateway's URL, the key, and a Claude model name the gateway routes:

```bash
curl -sS -w '\n%{http_code}\n' -X POST "https://llm-gateway.example.com/v1/messages" \
  -H "Authorization: Bearer <gateway-key>" \
  -H "anthropic-version: 2023-06-01" \
  -H "content-type: application/json" \
  -d '{"model": "claude-sonnet-4-6", "max_tokens": 1, "messages": [{"role": "user", "content": "."}]}'
```

**Read the result.**

| Response | Meaning or next check |
| :- | :- |
| `200` with a `content` field | The gateway reached the provider. |
| An error that names the model | Check that the gateway routes that name and that the provider serves it. |
| Any other `404` | Check the URL path and that the gateway routes the name. |
| `401` from the gateway | Check the key, and send it in `x-api-key` if your gateway reads that header. |
| `401` from the provider | The gateway's provider credential is wrong or expired. |

A `200` does not prove which model answered. A prefix or catch-all rule can send the name to a different model, so look in the gateway's logs.

**Repeat.** Run the request once for every model name Claude Code will request, including its background model.